**Why not just ask Claude what it thinks of our competitors' UX?**

*The suggested Claude Cowork audit prompt seems fussy. What does the extra wording buy me?*

Here is the prompt:

```
Run a heuristic audit of these competitors. Score each screen against Nielsen's ten heuristics plus our three custom ones, note where each competitor is stronger or weaker than us, and end with the three patterns worth stealing and the three to avoid.
```

Naming a rubric yields scores you can compare, where an open question yields impressions. "Stronger or weaker than us" measures every finding against your current product. The steal/avoid ending demands a clear recommendation, which turns the teardown into a decision instead of a report. Your files supply the evidence, with every score pointing at a frame in the working folder.